The incumbent's cost spread is the variation in cost across repeated runs of the current configuration with nothing changed. In a cost-reduction search for a Claude app it is the yardstick for any cost difference between prompt variants. One measured cleanup produced cleaned configurations whose costs fell inside that spread, which was measured later, so "the cleanup cost more" was within noise. The solid finding was different: the cleaned configurations missed entirely the cost interval that had been registered before the runs.